# Decision guide: which Slack example for Claude Managed Agents do you need?

Anthropic's public GitHub repositories hold more than one piece of Slack code for Claude Managed Agents, its hosted runtime for stateful, tool-using agents. The right place to look depends on the goal.

**If you want a notebook demo,** stay in anthropics/claude-cookbooks, which keeps the notebooks. There, `slack_data_bot.ipynb` wraps the analyst agent from `data_analyst_agent.ipynb` in a Slack bot. Mentioning the bot with a CSV returns the report in-thread, and replies continue the same session.

**If you want the runnable Slack × Claude Managed Agents app,** go to `managed-agents/slack` in `anthropics/claude-quickstarts`. The app was moved there because it is not a notebook, and claude-quickstarts is where runnable apps belong.

**If you want the app's code as it stood before the move,** look at commit `a97b9a2` in claude-cookbooks. The `managed_agents/slack` directory at that commit is the last version that the cookbooks repository carried:

```
https://github.com/anthropics/claude-cookbooks/tree/a97b9a2dc300635f0c26b5e05d0b54bbe0279ee5/managed_agents/slack
```

**If you already set up the old app and are switching to the claude-quickstarts version,** expect the same behavior, according to the claude-cookbooks README, along with three setup changes. The Anthropic webhook route became `/managed-agents/webhook` in place of `/cma-webhook`, which means updating the endpoint URL under Manage → Webhooks in Claude Console. The other two changes concern how the agent and environment are defined and created, and which file supplies the configuration.